**I assumed any Zoom Rivet receiver handles User OAuth the same way, so my Lambda setup can't be why installs fail. Is that a safe assumption?**

No, it isn't safe. For OAuth install or callback failures, the Rivet troubleshooting guide in the Zoom plugin (part of Anthropic's knowledge-work-plugins repository) tells you to verify that the receiver mode supports User OAuth, and it singles out the Lambda receiver as a caveat. Its wording is "Receiver mode supports User OAuth (Lambda receiver caveat)." If you run the Lambda receiver and see failing install redirects or callback errors, treat the receiver mode as something to confirm, along with the guide's checks on `installerOptions.redirectUri` and `stateStore`.